**Claude Code example: a test for `document_path_to_markdown`**

Claude Code, in a Claude Academy example, was asked to add a test covering a corner case of `document_path_to_markdown`. It completed the job with four tool calls: two read existing files, one updated a file, and one ran tests. Three of those four calls did nothing but gather information from the environment, and a single call modified it.